Hand-rolled resend logic sits inside a mystery-novel plotting tool: when Claude declines a quick-reply request, the code copies it, swaps the model and sends it again. The developer wants the second try at normal pace and worries that editing the request will spoil its credit token.

For a refused fast mode request (one with `speed: "fast"`) on the Claude API, your own retry gets standard speed when you delete `speed`. A credit token's validity depends on which fields change in the retry, and for `speed` the rule is one-directional. Deleting the field keeps the token valid. Adding it to a retry doesn't.

So the tool can safely drop `speed` from the copied request, but it shouldn't insert `speed` into the retry of a request that never had it. Keeping `speed` is appropriate only where you have fast mode on the fallback model, with any beta it needs.